**What `transfer_labels` writes to the query**

The `transfer_labels` function from the scvi-tools label transfer reference (bio-research plugin, Anthropic's knowledge-work-plugins repository) adds four results to the query AnnData. These are the scANVI cell type prediction, a score equal to each cell's highest soft prediction, a flag for whether that score meets the confidence threshold (0.5 by default), and the query cells' latent representation.

```python
adata_query.obs["predicted_cell_type"] = scanvi_query.predict()
soft = scanvi_query.predict(soft=True)
adata_query.obs["prediction_score"] = soft.max(axis=1)

adata_query.obs["confident_prediction"] = adata_query.obs["prediction_score"] >= confidence_threshold

adata_query.obsm["X_scANVI"] = scanvi_query.get_latent_representation()
```